Last Tuesday, an agent that builds concert stage-lighting cue sheets changed its approach halfway through a job, right after asking a stronger model for guidance. The developer wants to read that guidance now, but his app kept only the final cue sheet.

The guidance came from the advisor tool, a beta Messages API feature in which an executor model consults an advisor model that Anthropic runs server-side. The tool is eligible for zero data retention (ZDR): the advisor model's output is returned in the API response, and nothing is stored server-side after the response. To have a record for debugging, his application should save the response's `advisor_tool_result` blocks when they arrive.

ZDR restrictions still apply to Covered Models. These models, such as Claude Opus 5.6, require 30-day data retention unless the organization qualifies to use them with ZDR, and that requirement also applies when one is the advisor.